**Is it right that Anthropic's webinar on measuring AI Fluency uses a three-part framework?**

Yes. The listing for Anthropic's webinar "Measuring AI Fluency at Your Organization," scheduled for October 13, 2026, names what it calls a simple framework for measuring AI Fluency, and the framework has three parts: mindsets, access, and task success. The webinar's premise was that usage numbers such as seat counts and logins do not show whether people are getting good at using AI, so it was billed as a look at what to measure beyond usage.